**Is Docker Compose an officially recommended way to serve real customer traffic with self-hosted Claude Managed Agents, or only a sandbox for trying it out?**

It is for development, not for production. The Compose stack starts self-hosted Claude Managed Agents on one machine: the server, its PostgreSQL database and the workers that run sessions all live on that host. It serves plain HTTP, and agent tools run in containers on the same host, so the machine should hold nothing you need to protect.

When you move to production, Anthropic recommends deploying on Kubernetes with the two Helm charts that come with the release. Use Compose to learn the product and run first sessions, and plan the live deployment around those charts.